**Sending async results without declaring the wait tool**

Once a Claude Messages API conversation holds a `tool_result` marked `status: "running"`, or a further result for a call that already had one, `tools` must include the wait tool. On a message thread, adding that entry takes a new create request that replays the conversation, since a continue request can't send `tools`. Omitting the entry gets the request rejected before Claude is called, with a 400 error that reads in part:

```text
a request with a running or late result needs an entry for the wait tool
```